The tasting-notes agent of a tea importer works until a job needs its saved notes. Then the log on the Linux server shows `cannot create the memory store's folder` and `the worker host must make this mount path writable`.

Those lines come from a self-hosted worker for Claude Managed Agents (beta), which places memory store directories under `/mnt/memory`. Together they mean that the user the worker runs as cannot create directories there. Create the path and give that user ownership. Here the account is named `teaworker`:

```bash
sudo mkdir -p /mnt/memory
sudo chown teaworker /mnt/memory
```

macOS is the exception: a Mac host has its own preparation procedure, which applies instead of these commands. A session that was left idle by the failed mount can be requeued afterward with a `user.interrupt` event, and the next worker to claim it retries the mount.